Web search, web fetch, code execution and tool search are server tools on the Claude API, meaning that they run on Anthropic's infrastructure. None of them requires a beta header. Their `type` values are:

- Web search: `web_search_20260318`, `web_search_20260209`, `web_search_20250305`
- Web fetch: `web_fetch_20260318`, `web_fetch_20260309`, `web_fetch_20260209`, `web_fetch_20250910`
- Code execution: `code_execution_20260521`, `code_execution_20260120`, `code_execution_20250825`
- Tool search: `tool_search_tool_regex_20251119`, `tool_search_tool_bm25_20251119`

Model support differs by tool and by version.